**Q: I'm new to the Claude Tag API. I read a Slack channel's settings without `include_inherited`, and several setting sources came back null while `instructions` came back as an empty list. What does that mean?**

Those are the settings that the channel does not store. In the beta Claude Tag API, `BetaClaudeTagSettingSources` gives, for each setting, the settings level its value in `settings` comes from. Without `include_inherited`, two cases apply. A setting that the channel or workspace stores has a source naming that channel or workspace itself. A setting that it does not store has null, except `instructions`, which has an empty list in that case.